A telescope maker's style sheet is already settled, but the generated storefront ignores its mood and comes back in warm cream with serif headlines. The developer's prompt said only "dark and technical".

Cream and serif form the persistent default style of Claude Opus 4.8. The model follows explicit specs precisely, so a concrete brief is a reliable way to replace that default. The brief spells out visual direction, hex palette, typography, corner radius, layout sections and button hover behavior:

```text
Design a desktop landing page for a telescope maker.
Direction: cold, monochrome and restrained, with no bright accent colors.
Palette: #E9ECEC, #8C9A9E, #44545B, #11171B.
Type: square, angular sans-serif with wide letter spacing; uppercase headlines.
Use 4px corner radius on cards, buttons and inputs.
Sections: hero, benefit grid, lens specifications, cta.
Buttons: flat, with transition: all 160ms ease out on hover.
```

Each line swaps a vague adjective for a value that Claude Opus 4.8 can apply.